A prompt such as "Schedule a post to LinkedIn and X for tomorrow at 9am announcing our new feature" is how a Claude Code user can ask for a scheduled post on two platforms, and "List all my connected social media integrations" asks which accounts are linked. Before giving natural-language requests like these, the user sets an environment variable named `POSTIZ_API_KEY`. That variable and these sample prompts belong to Postiz, the social media automation plugin made by Nevo David.